Rangers updating a hiking-trail guide ask Claude to change a distance or a closure note in the trail descriptions. The developer needs a small function that applies the swap only when it is unambiguous. Claude requests these edits with the `str_replace` command of the text editor tool (`str_replace_based_edit_tool`), and the application can fulfil them in Python like this:

```python
def safe_replace(file_path, old_text, new_text):
    """Replace text only if there's exactly one match."""
    with open(file_path, "r", encoding="utf-8") as f:
        content = f.read()

    count = content.count(old_text)
    if count == 0:
        return "Error: No match found"
    elif count > 1:
        return f"Error: Found {count} matches"
    else:
        new_content = content.replace(old_text, new_text)
        # Write ? for invalid Unicode, since an error here would leave the file empty
        with open(file_path, "w", encoding="utf-8", errors="replace") as f:
            f.write(new_content)
        return "Successfully replaced text"
```

The value of `count` picks the branch. Zero returns the no-match error, anything above 1 returns an error with the number found, and exactly 1 rewrites the file and reports success. Reading uses `encoding="utf-8"`, and writing adds `errors="replace"`.